# Worked example: two tickets after a Claude Desktop on 3P update

Priya administers Claude Desktop on third-party (3P) for her company. This is the regular Claude Desktop app, set up through a managed configuration to use third-party inference. On Monday she installs a new version across the fleet, and two tickets arrive.

**Ticket one.** A colleague left Claude Desktop open during the installation and asks whether anything is expected of him. Priya answers that apps that were open should be restarted after a new version is installed, and he restarts his. Had he reported that Claude kept crashing after the new version went in, she would have turned to the troubleshooting guide for that symptom.

**Ticket two.** An analyst reports that chats fail on her laptop, and so do tasks, in which Claude works with files and tools on the device, and Code sessions. Priya recognizes the combination: endpoint security software on a device is able to block all three in Claude Desktop on 3P. She opens the troubleshooting guide for that symptom.

She also decides to bring in the company's Anthropic representative, and a diagnostic report exists for that purpose. On the analyst's laptop she opens Claude Desktop, selects **Help → Troubleshooting → Generate Diagnostic Report**, and clicks **Export to file**. Before passing along the `.zip`, she reads `provider-status.txt` to see whether the provider settings are complete and valid, and `deployment-mode.txt` to confirm that the app is in third-party mode. Secret values in `managed-config.txt` are already redacted by the app.